The prospect-intake skill in Anthropic's Claude for Financial Advisors plugin handles the intake step for a new prospect and lists three areas as out of scope. It produces no proposed allocation, fee schedule or expected-outcomes modeling. It does no transition/ACAT paperwork. It makes no performance projections or return assumptions. The full investment proposal is a separate next step, which the firm's analyst team builds from the Analyst Handoff, the internal document of consolidated account detail that the skill produces.